The `add-registry` command in the Claude Cookbooks repository (anthropics/claude-cookbooks) adds a notebook to `registry.yaml`. Its file, `.claude/commands/add-registry.md`, begins with frontmatter, the metadata block between two `---` lines, and the `allowed-tools` key there lists four tools:

```yaml
---
allowed-tools: Read,Glob,Grep,Edit
description: Add a new notebook to registry.yaml
---
```

The allowed tools are Read, Glob, Grep and Edit, written as one comma-separated value.